**We handle a lot of regulatory change, and I'd like to save time on rewrites. If Anthropic's claude-for-legal policy-diff skill finds that a policy is out of date, will it write the revised language too?**

It won't. Drafting policy updates is explicitly outside the scope of the policy-diff skill in the claude-for-legal regulatory-legal plugin. Its job is to identify what needs updating: which policies a changed regulation touches, and how far each one falls short of the new requirements. For each matched requirement it states a specific change needed, such as "add a paragraph on X", and names the policy owner from your index. Writing the actual update is left to policy-drafting or to a human.